Aisha administers Zoom apps for a university and has been asked which permissions an app needs to read QoS summaries for meetings and webinars. She hopes one permission name will cover both calls.

She should not assume so. The QSS reference in the partner-built Zoom plugin for Claude (`skills/rest-api/references/qss.md` in anthropics/knowledge-work-plugins) notes that scope names, the names of those permissions, are defined per operation and frequently use granular scope names. Its endpoint tables give method, path, summary and operation ID, with no scope column. The reference says to check the Zoom API Hub operation page for the exact scopes before implementation.

For Aisha, that means looking up `dashboardMeetingParticipantsQOSSummary` and `dashboardWebinarParticipantsQOSSummary` separately on the Zoom API Hub and recording the scopes shown for each before the developers start building.